**Pull request description: add a Claude Academy reader (Python SDK)**

*Purpose.* This change reads our Claude Academy enrollments (one record per member per course) from the Admin API, which serves them to Claude Enterprise organizations that haven't enabled HIPAA readiness.

*Deployment needs.* Upgrade to the latest Anthropic Python SDK. Our primary owner has created an Enterprise Admin API key in claude.ai with the `read:academy` scope. It unlocks members' email addresses and course records for anyone holding it, so it lives in the secrets manager and reaches the process as `ANTHROPIC_API_KEY`.

```python
client = anthropic.Anthropic()

def read_all():
    return client.organization.academy.enrollments.list(
        order_by="updated_at", order="asc", limit=1000
    )

def read_since(last_updated_at):
    return client.organization.academy.enrollments.list(
        updated_at_gte=last_updated_at,
        order_by="updated_at",
        order="asc",
        limit=1000,
    )

def show(enrollments):
    for enrollment in enrollments:
        if enrollment.actor.type == "user_actor":
            print(
                f"{enrollment.actor.user_id}: {enrollment.course_id} "
                f"({enrollment.status.type}, {enrollment.updated_at.isoformat()})"
            )
```

*Notes for reviewers.*

- `read_all` serves the first run. Ascending `updated_at` order starts with the oldest change, which lets the following run continue from the last enrollment read.
- `show` contains no paging logic because iteration fetches additional pages automatically. The value 1000 is a page size and doesn't bound the total.
- The `user_actor` check guards the actor's fields, as Anthropic can add types of actor.
- `read_since` serves every later run. The caller passes the largest `updated_at` read so far.

*Known limits of `read_since`.* Unchanged enrollments can reappear, and enrollments that left the list go unreported. An enrollment might also be missed when its member rejoins, or when an email address or course title changes.